**Channel only in channels shared across workspaces (Claude Tag)**

**Channel only** is the Claude Tag setting that gives Claude channel-only access. In a Slack channel shared across workspaces in an Enterprise Grid, channel-only access applies even when the channel has no guest, and that can make a federated connection, such as a gateway or cloud identity, fail there. A channel created at the Enterprise Grid organization level counts as shared across workspaces, even if it appears in only one workspace.